To see in code how Claude can write a concise summary of each document and rank those summaries by relevance to a query, the approach called summary indexed documents, there is a published example to read. Someone looking for a complete implementation of contract summarization with Claude ends up at the same address. Both are in the summarization recipe of the Claude Cookbook: https://platform.claude.com/cookbook/capabilities-summarization-guide.